After an error on a two-value update, the on-call engineer for a ferry-schedule assistant hesitates to run it again, fearing that the first value will be applied twice.

Nothing accumulates. In Claude Platform's Rate Limits API, each entry sent to the Set Workspace Rate Limits endpoint sets or clears an absolute value, so resending the same request is safe.

```json
{"limits": [
  {"type": "requests_per_minute", "value": 800},
  {"type": "output_tokens_per_minute", "value": null}
]}
```

The error may have left a partial update. Once a request passes validation, entries are applied one at a time, and those before the failing entry stay applied. Here the 800 could be stored while the output override remains.

One check is worthwhile first: a resend replaces any change that someone else made in between to the limiter types it names. This endpoint is not available on Claude Platform on AWS.